**Q: So with the claude-for-legal worker-classification skill, only a confirmed employee gets sent on to the hiring review, right?**

Right. In the next steps of this skill from Anthropic's employment-legal plugin, a confirmed W-2 employee is routed to `/employment-legal:hiring-review`, which reviews the offer letter, restrictive covenants and jurisdiction-specific requirements. A confirmed independent contractor needs no offer letter review, but the written agreement should reflect terms that support contractor status before the engagement starts. An agency or vendor engagement is structured through that entity, and the company coordinates with it on the worker agreement. No hiring review is needed in that case either.